**What Claude for Manufacturing leaves untouched in the ERP**

Releasing orders, confirming pick lists, changing item prices, and approving or changing purchase orders are all off limits to Claude for Manufacturing skills. So are creating, holding, splitting, rescheduling or deleting work orders, and adding, changing or deleting customer orders. These actions are technically reachable, but `shared/erp-connectors.md` states that none of them is ever called. They are the write transactions exposed by the Infor M3 server.